A wine shop's catalogue importer retries whenever Claude's JSON lacks a field or a tool call arrives malformed.

Structured outputs on the Claude Messages API (`/v1/messages`) address the first problem, and strict tool use (`strict: true` on tools) the second. They share one grammar pipeline, which stores no prompts or outputs and caches only the JSON schema, for up to 24 hours since last use.

That cached schema makes both "Yes (qualified)" for zero data retention (Legacy ZDR and the beta EFS ZDR): eligible, with a bounded artifact retained briefly. Both are also eligible for HIPAA readiness, with the rule that protected health information (PHI) must not be included in JSON schema definitions.

One exception concerns availability. Under EFS ZDR, a customer-managed key turns off structured outputs with Claude Fable and Claude Mythos models.